**Q: User entered one email, Claude for Government shows "Signed in with a different account." Why?**

Your agency's identity provider returned a different email address from the one the person typed. The person can continue as the returned address.

Action is needed only if sign-in then finds no organization for that address. Claude for Government routes people to a tenant by email domain, so the tenant administrator has two options: verify the returned address's domain under **Domains** on the Identity and access page, or correct the address that the identity provider sends.